A newsroom editor, Samir, wants a dashboard that shows which posts have been pinned in the breaking-news channel on Zoom Team Chat and opens a tip that a reporter passed along from another conversation.

The Chat Messages tag of the Zoom Team Chat API includes three operations that fit this kind of work:

```
GET   /chat/channels/{channelId}/pinned     listChannelPinnedMessages
GET   /chat/forwarded_message/{forwardId}   getForwardedMessage
PATCH /chat/channel/message/events          PerformMessageOfChannel
```

The first lists the pinned history messages of a channel, and the second gets a forwarded message by its `forwardId`. The third performs operations on the message of a channel. Its path uses the singular `channel`, unlike the plural `channels` in the pinned path, so Samir's developer copies it exactly. The Zoom plugin for Claude lists all three in `team-chat.md`, under base URL `https://api.zoom.us/v2`.